Something told to a Managed Agent in one session will not be available in a later one if no memory store is attached, because nothing persists between sessions. The "Agents that remember" workshop from Code with Claude 2026 presents this as intended behavior: sessions are isolated by design, each acting as its own silo. Its name for this amnesiac state is the "goldfish" baseline.